`--aws-api-key-stdin` reads an API key piped to the Anthropic CLI (`ant`) for use with Claude Platform on AWS, which requires `ant` 1.42.0 or later. The key is one generated in the AWS Console. It replaces the usual method, in which requests are SigV4-signed with credentials from the AWS default credential chain. If an environment variable suits you better than a pipe, put the same key in `ANTHROPIC_AWS_API_KEY`.